**Case study: one analytics Agent Skill, one sales question**

An analytics team packages its database knowledge as a custom Agent Skill, a directory that Claude reads from a virtual machine's filesystem. Next to the main `SKILL.md` file, the team bundles all three kinds of Level 3 content, the files that load only as needed:

| Kind | What the team includes | Strength |
| --- | --- | --- |
| Instructions | Extra Markdown files with specialized guidance and workflows | Flexible guidance |
| Code | An executable script, `validate.py` | Reliability, through deterministic operations |
| Resources | Dozens of database schemas, plus templates and examples | Factual lookup |

A user asks for a query that totals last quarter's sales. The request matches the Skill's description, so the Skill is triggered and the following happens:

1. Claude reads `SKILL.md` with a bash command, which brings the main instructions into the context window.
2. Those instructions refer to the schema files. This task needs only the sales schema, so Claude reads that single file with another bash command.
3. The instructions say to check the result with `validate.py`. Claude runs the script through bash and receives its output and nothing else.

Every other schema stays on the filesystem and costs zero tokens. This behavior is on-demand file access: however many reference files a Skill holds, Claude loads the ones the current task calls for.

The split also matches each job to a content type. Column names are facts to look up, so they are resources. Validation must be dependable, so it is code. Advice on approaching unusual reports needs room for judgment, so it is written as instructions.